**I'm fairly new to IT security, and a colleague mentioned the Anthropic and Google Cloud webinar on securing agents. What problem is it trying to solve, and why is it coming up now?**

The webinar, "Claude on Google Cloud: Monitoring and Securing Agents at Scale," poses two questions for security and IT teams. The first is how to enforce what an agent is allowed to do. The second is how to trace and audit what the agent actually did. According to the webinar's description, these questions arise because autonomous agents can now take actions across systems, make decisions without manual human review, and operate at scale. Anthropic and Google Cloud present the session as a technical one about answering both questions in production.